Content scan retry in claude.ai, where it is offered, scans a plugin's waiting version or, when there is none, its served version. No other version qualifies, including a release pipeline's new build. The Claude Plugins API itself has no request for a new scan, and reading a version through it never starts one. The other way to scan the same files again is to upload them as a new version, which gets its own scan; that applies to an organization-owned plugin in a `manual` marketplace. With neither option available, contact support.